`include_inherited=true` changes which groups appear when Claude's Rate Limits API (Admin API) lists a workspace's limits. The `data` array gets an entry for each group that applies to the workspace and has an organization-level value, whether or not anything in it is overridden. A model group applies once the workspace can access one or more of its models. A `batch` group can show up this way, with `models` set to `null` and this inherited limit:

```json
{
  "type": "enqueued_batch_requests",
  "value": 500000,
  "org_limit": 500000,
  "source": { "type": "organization" }
}
```